**Briefing for a new Claude for Government tenant administrator: limits and warnings you will meet**

A tenant administrator manages the tenant that contains an agency's organizations. Some actions are refused, limited, or preceded by a warning, and these are the rules behind them.

You may find that one administrator can't be removed. Release 2026.11.19.1 tied single sign-on to verified domains. Connecting it for the first time requires a tenant administrator with an address at a verified domain, and once it is connected, the last such administrator is protected from removal.

A quick run of changes on the **Admins** page can also stop. That release limited how often tenant administrators can be added or removed. An attempt past a limit changes nothing, and the page tells you when to retry. Your colleagues will hear about the changes that succeed, because an email tells the tenant's administrators when one of them adds or removes a tenant administrator.

Removing someone's Primary Owner role brings up a warning, also from 2026.11.19.1, that routing rules can then move the person to another organization.

On the **Config** page, an organization's group settings offer the lock option only on the **Allowed connectors**, **Approved plugin sources**, and **Blocked plugin sources** lists. Release 2026.11.19.1 took it away elsewhere. Locks and values saved earlier were left in place, and such a lock remains removable.

One limit became looser. Release 2026.11.17.1 extended the maximum **Session idle timeout** to 28 days (40,320 minutes) from 96 hours. If a predecessor saved a value above 96 hours, it started to apply with that release, up to the 28-day maximum.